**Given only a Claude Tag Bundle target, can I work out which Bundle it belongs to from the object?**

You can't. A Bundle target, the record of one Bundle attached to one Slack channel or workspace, doesn't hold its Bundle's ID. Requests for the target need both the target ID and the Bundle ID, so keep the two together from the start. With the Anthropic Python SDK, the target ID comes first and the Bundle ID goes in `bundle_id`:

```python
client = anthropic.Anthropic()

target = client.beta.organization.claude_tag.bundles.targets.retrieve(
    "btgt_011CZkZpBv9yQd6wKhAr8MnU1CZkZwPd5fSj8tMxUr3ZcH",
    bundle_id="capp_011CZkZjLP1cWxj5EtMmdgbq",
)

print(target.type)
```

The `beta` segment in the call path matches the feature's status: the Claude Tag API is in beta, and it's available to Claude Enterprise organizations only.